**Q: I thought a Claude 5 model was required for schema-bound answers. We're pinned to 4-series IDs. Are we out of luck?**

Six Claude 4-series models support structured outputs, the Claude Platform feature that makes a response follow a JSON schema sent with the request:

- Opus: `claude-opus-4-8`, `claude-opus-4-7`, `claude-opus-4-6` and `claude-opus-4-5-20251101`
- Sonnet: `claude-sonnet-4-6`
- Haiku: `claude-haiku-4-5-20251001`

Two of the IDs carry a date suffix, `claude-opus-4-5-20251101` and `claude-haiku-4-5-20251001`, so compare your pinned values against the exact strings. If yours is among these six, you can use structured outputs without moving to a 5-series model.